# Native Visual Studio Project Versus CMake for Zoom Meeting SDK Windows Apps

For new projects built on the Zoom Meeting SDK for Windows, the zoom-meeting-sdk-windows skill takes a fixed side. The skill, which ships in the partner-built Zoom plugin in Anthropic's knowledge-work-plugins repository, tells Claude not to use CMake and always to generate a native Visual Studio solution (`.sln`) with a `.vcxproj` project file. It describes this as a preference hard-won from real project experience.

The skill gives five reasons, and each is its own judgment in favor of the native format over CMake.

| Consideration | The skill's case for `.sln` + `.vcxproj` |
|---|---|
| Familiarity | Windows C++ developers find it the more standard and familiar format. |
| Opening the project | A double-click on the `.sln` opens it in Visual Studio immediately. |
| Project settings | Include directories, library directories and preprocessor defines are easier to view and change in the Property Pages UI. |
| Tooling | It requires no additional CMake tooling and no CMake configuration step. |
| Maintenance | Developers find it friendlier and easier to understand and maintain. |

A second preference, listed alongside this one, also concerns how a developer works inside Visual Studio. The project's `config.json`, which contains `sdk_jwt`, `meeting_number` and `passcode`, must be visible in Solution Explorer, Visual Studio's project tree, and must be easy to edit from there. The skill's stated aim is that a developer never has to go hunting for the file in File Explorer.